**How to connect Claude to an MCP server from Go (MCP Connector, beta)**

The MCP Connector lets a Claude API request name an MCP server by URL and use that server's tools. It is a beta feature, so the Go SDK reaches it through `client.Beta.Messages.New` with `anthropic.BetaMessageNewParams`.

1. Turn on the beta by listing `anthropic.AnthropicBetaMCPClient2025_11_20` in `Betas`.
2. Declare the server in `MCPServers`. Each `BetaRequestMCPServerURLDefinitionParam` entry gives a `URL` and a `Name`.
3. Add a toolset to `Tools`, a slice of `anthropic.BetaToolUnionParam`, using the `OfMCPToolset` member. Its `MCPServerName` must name the server from step 2. The connector needs both the server entry and the toolset.
4. Build the user message with the beta helpers `NewBetaUserMessage` and `NewBetaTextBlock`.

Here is the request for `claude-opus-5-6`:

```go
response, err := client.Beta.Messages.New(ctx, anthropic.BetaMessageNewParams{
    Model:     "claude-opus-5-6",
    MaxTokens: 16000,
    Betas:     []anthropic.AnthropicBeta{anthropic.AnthropicBetaMCPClient2025_11_20},
    MCPServers: []anthropic.BetaRequestMCPServerURLDefinitionParam{
        {URL: "https://mcp.example.com/mcp", Name: "my-server"},
    },
    Tools: []anthropic.BetaToolUnionParam{
        {OfMCPToolset: &anthropic.BetaMCPToolsetParam{MCPServerName: "my-server"}},
    },
    Messages: []anthropic.BetaMessageParam{
        anthropic.NewBetaUserMessage(anthropic.NewBetaTextBlock("List my open tickets")),
    },
})
if err != nil {
    log.Fatal(err)
}
```

5. Read the outcome by looping over `response.Content` and switching on `block.AsAny().(type)`. An `anthropic.BetaMCPToolUseBlock` describes a call through `ServerName`, `Name` and `Input`. An `anthropic.BetaMCPToolResultBlock` holds the result: `IsError` flags a failure, and for a block `b` the raw content comes from `b.JSON.Content.Raw()`.